Under `unrestricted` networking, a Claude Managed Agents (beta) cloud sandbox can send requests to any internet host outside a general safety blocklist, and whatever the sandbox holds can leave it. That covers files, tool outputs and any credentials or secrets placed inside. Keep secrets and sensitive files out of such a sandbox, and hand the agent only the credentials that its task needs.